**When an `export` line never reaches Claude's commands**

A shell profile can be correct and a variable can still be absent from commands in a Claude Desktop Code tab session on macOS or Linux. One cause is the session's Claude Code version. Releases earlier than v2.1.304 don't hand variables exported in files such as `~/.zshrc` or `~/.bashrc` to commands. Look up the version your session uses and compare it with v2.1.304 as part of troubleshooting.